An IT administrator at a logistics company runs a small service that approves or rejects employees' prompts to Claude. The service needs a restart tonight, and she wants to know whether staff will be blocked while it cannot answer.

The Compliance API's Get effective organization settings endpoint reports this. With Inference hooks, the organization's endpoint is asked for a verdict on each inspected prompt, and the `inference_hooks_configuration` setting describes how. Its `fail_mode` field covers requests that get no verdict: `fail_open` allows them and `fail_closed` blocks them. She should read `shadow_mode` too. While it is true, verdicts are only recorded and requests are never blocked, whatever `fail_mode` says.

```bash
curl https://api.anthropic.com/v1/compliance/organizations/$ORGANIZATION_ID/settings \
    -H 'anthropic-version: 2026-10-21' \
    -H "Authorization: Bearer $ANTHROPIC_COMPLIANCE_API_KEY"
```

The setting is present only while `inference_hooks_enabled` is true and an endpoint has been saved. When it is absent, no prompt is inspected.